On Claude Opus 5, the effort setting is not a dependable way to control response length. The model's default user-facing responses can run long, and turning effort down doesn't reliably make them shorter. The way to get briefer output is an explicit request for conciseness in the prompt. This makes Claude Opus 5 an exception to the general tendency of Claude's latest models, which are less verbose than previous models by default.